An `evaluated_permission` of `ask` marks a tool call in Claude Managed Agents (beta) that has paused for confirmation, under `always_ask` or under `auto` with no determination. It can appear on `agent.tool_use`, `agent.mcp_tool_use` or `agent.custom_tool_use` events. A loop following dynamic workflow runs that answers only `allow` custom tool calls leaves such a call waiting indefinitely, so add a branch that answers each one. Deny when the client is unattended. Never allow every call, because `always_ask` would then act as always allow.